Scheduled deployments, the beta Claude Managed Agents feature that starts agent sessions on a cron schedule, are not eligible for zero data retention (ZDR). One exception exists: self-hosted Managed Agents under Legacy ZDR. The sessions that a deployment starts are stateful resources, and each session's transcript persists until you delete it.